# Briefing: the StockPilot workshop from Code with Claude 2026

**What it is.** "Compose multi-agent systems with Skills and MCP" is Workshop W5 of Code with Claude 2026, a 45-minute session. Its sample application is StockPilot, an inventory-management agent. Anthropic published the materials in the `agent-decomposition/` folder of the GitHub repository anthropics/cwc-workshops, where they are labeled as not maintained and not accepting contributions.

**The scenario.** In the workshop's invented backstory, participants inherit an agent built for an outdoor-gear retailer. Six months of production use left it with 12 tools, 3 hardcoded subagents and a system prompt of 402 lines. The workshop does not blame any single addition: "Every piece was a reasonable decision when it was added. The aggregate is the problem."

**The task.** Participants break the agent apart using three means: Skills (instructions that an agent reads on demand), code execution, and one well-placed subagent. The agent runs on Claude Managed Agents (CMA), and participants run evals after every change to see which tasks flip.

**Where MCP fits.** Although MCP is in the title and the workshop calls it the production data-access pattern, the exercise reads its data from CSV files uploaded to the CMA sandbox. The workshop describes this as "same lesson, simpler plumbing."

**How the hands-on time is spent.** A 30-minute build runs through three cycles of observe → diagnose → decide → verify. Participants edit `agents/starter/agent.py`, whose TODO comments are written as questions and not as instructions. For each tool, the participant chooses among keep, code-exec, skill and delete. The workshop suggests one decomposition and invites anyone who sees a different one to try it.